A release manager named Tomás is reviewing a sample agent that a colleague wants to adapt. He knows it can reach GitHub, but he asks what else it can do: can it look things up online, or open files?

For the Observability Agent in Anthropic's claude-cookbooks repository, one of the Claude Agent SDK recipes, the architecture diagram answers this. Besides the GitHub MCP Server, the agent has a Tools branch with two entries: WebSearch, and Read, labelled "Read Files". The relevant Mermaid lines are:

```mermaid
    Agent --> Tools[Tools]
    Tools --> WebSearch[WebSearch]
    Tools --> Read[Read Files]
```

So Tomás can list the agent's drawn capabilities as three: GitHub access through the MCP server, web search through WebSearch, and file reading through Read. No other tools appear in that diagram.